`getMeetingUsage(meetingId)` is the function that the partner-built Zoom plugin's "Minutes Calculation for Billing" guide uses to measure Meeting SDK usage for past meetings. It queries the Zoom Reports API at two endpoints in parallel through `Promise.all`: the meeting report and its participants list, the latter with `page_size: 300`. Both requests authenticate with a Bearer access token. `encodedId` is the meeting ID prepared for the URL.

```javascript
const [meeting, participants] = await Promise.all([
  axios.get(
    `https://api.zoom.us/v2/report/meetings/${encodedId}`,
    { headers: { 'Authorization': `Bearer ${accessToken}` }}
  ),
  axios.get(
    `https://api.zoom.us/v2/report/meetings/${encodedId}/participants`,
    { 
      params: { page_size: 300 },
      headers: { 'Authorization': `Bearer ${accessToken}` }
    }
  )
]);
```